**Q: A timer seems like the obvious way to get updates from a busy Claude agent: ping it every so often. Is there a smarter trigger?**

**A:** Trigger on silence instead. In your tool loop, count the steps in which Claude shows the user nothing. Once several have passed in a row, append a turn-scoped system message that asks Claude for an update. A turn-scoped system message is a `system` entry in `messages` whose instruction lasts until the next user message. Because the reminder waits for several silent steps, it arrives only when it's needed, and an agent that is already reporting never gets one. Anthropic's Python example for the Claude API waits for five silent steps. The pattern is in beta and uses two beta names: `thinking-display-updates-2026-08-18` and `mid-conversation-system-clear-at-2026-08-21`.